After a rebrand, an IT administrator with the Owner role on Claude Enterprise finds that Claude still addresses staff by the old team name and follows a style guide the company has dropped. Leadership wants no company-wide rules at all for now. The old text lives in the organization instructions, the custom instructions that Owners and Primary Owners on Team and Enterprise plans set for chat, Claude Cowork, and Claude Code. To remove them entirely, he finds the Organization instructions section, clears the text area, and clicks "Save changes." Changes may take up to an hour to take effect across Claude products, so the old name can linger for a while. He can then start a new conversation to check the result.